A counter variable, an `if`, and a `break` clutter a small diagnostic command in a bike-rental company's Java backend. All it should do is print up to 50 of the company's Claude message batches, the groups of requests it submits for batch processing to classify damage reports.

The Anthropic Java SDK lets paginated results be handled as a Java `Stream`. The `autoPager()` method on a page fetches further pages automatically, and calling `.stream()` on its result allows standard stream operations such as `limit`, which replaces the hand-written counter.

```java
import com.anthropic.models.messages.batches.BatchListPage;

BatchListPage page = client.messages().batches().list();

page.autoPager()
    .stream()
    .limit(50)
    .forEach(batch -> IO.println(batch));
```

At most 50 batches reach `forEach`. `IO.println` follows JDK 25 style; the SDK supports Java 8 and later, where `System.out.println` takes its place on earlier versions.